Vocabulary size, performance, and the ability to cope with out-of-vocabulary words can all be affected by one design choice in a language model such as Claude. Text is encoded into units called tokens, and bigger ones are used where possible because they make pretraining and inference more data efficient. Uncommon or never-before-seen words call for smaller ones. The design choice in question is the tokenization method.